The deal-review component is one of two items included in the CREparser Deal Review plugin on the Claude marketplace. It reviews commercial real estate deal documents using the cre_* tools. Its listed tasks include abstracting leases and loan agreements, reviewing rent rolls and tying them out against leases, and checking T12s (T12 operating statements).